Two similarly named Google Cloud rules govern who may receive permissions in a hiking-trail guide's project. The developer edited one to admit Anthropic and assumed the other was a duplicate.

They aren't duplicates. Setting up customer-owned storage for Enterprise Frontier Safeguards (EFS, beta), your own bucket for Sealed Safety Data, means changing every such constraint that applies to the bucket's project:

- `constraints/iam.managed.allowedPolicyMembers` takes single accounts. Add all the required ones: Anthropic's seven and the project's Cloud Storage service agent, each prefixed with `serviceAccount:`.
- `constraints/iam.allowedPolicyMemberDomains` takes whole organizations only. Either override it on the project after enforcing the first constraint with your organization and those accounts, or remove it for the apply and restore it, repeating that at any later apply that adds or replaces a grant.

If both apply, change both. Expect up to 15 minutes before an edit takes effect.